# Briefing: adopting the Claude Security plugin for Claude Code

**What it is.** The Claude Security plugin is the in-session version of Claude Security, Anthropic's hosted product for vulnerability detection and patching. It runs inside a Claude Code session.

**Where it fits.** According to the plugin's README, Claude Security reasons about code as a human security researcher would. The README presents it as an addition to SAST (static application security testing), dependency scanning and code review, and says it does not replace them.

**What to expect from results.** Scans are nondeterministic, so two scans of identical code can surface different findings. The README says that the same scan finds more over time as models improve, and that running scans regularly builds coverage.

**What it requires.**

- Claude Code with the plugin installed
- Python 3.9 or newer on `PATH`
- A git checkout for scanning changes and for suggesting patches (a whole-repository scan works without one)

**What it reports.** Through Claude Code's built-in telemetry, the plugin sends its Python minor version and a set of usage counts: scans started and finished, findings by severity, patches drafted, which step failed when one does, and how often a scan is suggested after a push.

**Settings.**

| Setting | Effect |
| --- | --- |
| `DISABLE_TELEMETRY=1` | The counts are not sent to Anthropic |
| `DO_NOT_TRACK=1` | The counts are not sent to Anthropic |
| `CLAUDE_CODE_DISABLE_NONESSENTIAL_TRAFFIC=1` | The counts are not sent to Anthropic |
| `CLAUDE_SECURITY_SCAN_TIP=off` | The plugin stops suggesting a scan after a push |

The first three are Claude Code's own settings, and any one of them is enough. The fourth controls the scan suggestion itself.